A wealth manager has a client call in an hour about a company that reports soon. He would like to see the opening paragraphs of the preview now, while the competitor figures are still being gathered.

The `earnings-preview-single` skill in the partner-built S&P Global plugin, found in Anthropic's `anthropics/financial-services` GitHub repository, does not work in that order. Its Critical Rule reads: "You MUST complete ALL research and data collection (Phases 1-5) BEFORE writing any part of the report."

The skill runs in numbered phases. Phase 1 sets up the company profile, Phase 2 analyzes the earnings transcript, and the HTML report is generated in Phase 7. No section is drafted early, so the manager has to wait until Phases 1-5 are finished before any text of the earnings preview is written.